**Claude Tag admin**

A Claude Tag admin is a member of the Claude organization whose custom role includes the **Claude Tag Admin** permission. That permission is available on the Enterprise plan. Without holding the Owner role, a Claude Tag admin manages bundles (named sets of connectors, repositories, allowed domains, plugins, and instructions), chooses where they apply, and edits workspace and channel settings.